Error messages on Viktor's forum software often contain text typed by visitors. As its maintainer, he asks what an automated reviewer would do if such text read like an order to close a bug or change the code.

The agent in the Sentry triage quickstart for Claude Managed Agents (`managed-agents/sentry` in anthropics/claude-quickstarts) treats all Sentry content as untrusted data. It treats output from Seer, which supplies root-cause analysis when available, the same way. The agent's scope is also narrow: it does not resolve issues, modify code, run Autofix or open pull requests. What it produces is a one-page `TRIAGE_REPORT.md` with evidence, root cause and remediation guidance, and acting on that guidance is left to Viktor.